**Server-side fallback: streaming mode does not change the mid-output charge**

Server-side fallback (the Claude API beta that reruns a refused request on another model) bills an attempt that declined partway through its output, and it does so for streaming and non-streaming requests alike. In a non-streaming response, the text written before the decline is left out, yet it remains billable at the prices of the model that wrote it. Switching streaming off hides that partial output from the response without removing its cost.